Backend engineer Darnell wants the Anthropic SDK for Python to be more forgiving. His patch rejects a bad value before it is sent, fills in a field the caller left out, and raises an exception when a response contains a category the library has never seen.

All three changes run into `REVIEW.md` in anthropics/anthropic-sdk-python, which lists them as Important. The early rejection counts as "A client-side copy of validation that the API does" if the Claude API already checks that value. Filling in the field falls under code that "validates, reorders, defaults or drops part of a request the caller built". The exception falls under code that fails on an enum member, union variant or field this version does not know.

To clear review, Darnell's patch leaves that validation to the API, passes the caller's request along as built, and keeps working when an unknown value arrives.